An admin of an individual Claude organization who wants a Compliance API key that works across every organization in the company can't create one anymore. Staying unenrolled makes no difference, since the limit applies whether or not the company has enrolled. Anthropic announced the change in the Claude changelog entry that made centralized management generally available.